CreateDeployment and UpdateDeployment are the Claude Managed Agents (beta) operations for defining a scheduled deployment, the resource that runs an agent on a recurring cron schedule. CreateDeployment makes a new one, and UpdateDeployment changes the configuration of an existing one. Both use `POST`:

```
POST /v1/deployments                    # CreateDeployment
POST /v1/deployments/{deployment_id}    # UpdateDeployment
```

In the Python and TypeScript SDKs, the methods are `client.beta.deployments.create` and `client.beta.deployments.update`.